**Q: My manager wants Claude in Slack managed from code. What has to be in place before I write anything?**

Two things. First, your company must be a Claude Enterprise organization: the Claude Tag API, which manages Claude Tag in Slack, is in beta and is available only to those organizations.

Second, you need an Enterprise Admin API key. Your organization's primary owner creates it in claude.ai at **Organization settings > API** (https://claude.ai/admin-settings/api-access). A key created in the Claude Console doesn't work with this API, so any Console key you already have won't get you started.

When you request the key, ask for the scopes your code needs: `read:claude_tag`, `write:claude_tag`, or both. No other scope grants access.